**I figure the fastest prep is to have Claude build the simulator and start sparring right away. Any reason not to?**

Asking for the research first is the better order. Jumping straight into the practice tool means defending your position before you have studied what the other side will say. Tell Claude:

```
Show me the research brief first, then create the simulator.
```

The research brief is Claude's analysis of the strongest opposing arguments, and the simulator is the interactive tool where you practice against them. Reading the brief beforehand gives you time to understand those arguments before you start defending your position.